**Types and enums (Zoom Video SDK for React Native)**

"Types and enums" is the last of the three headings in the React Native module map that ships with the Zoom plugin, a partner-built Claude plugin in Anthropic's knowledge-work-plugins repository. Under it, the map records three entries for the Zoom Video SDK for React Native. The first entry is the join/init config types. An event enum/type map comes second. The third entry is a group of enums for four subjects: error, status, permission and resolution.